# Troubleshooting: Claude Code still prompts in `acceptEdits` mode

**Symptom.** A Claude Code session on your computer is in the `acceptEdits` permission mode, which auto-approves file edits and some filesystem commands, yet a permission prompt appears.

Work through these causes.

**The path is out of scope.** Auto-approval reaches only your working directory and `additionalDirectories`. A path anywhere else can prompt.

**A symlink leads out of scope.** Claude Code runs a symlink check on each path. When a write resolves to somewhere beyond the working directory and `additionalDirectories`, it loses auto-approval even if the path as typed looks local.

**The target is protected or the removal is critical.** Writes to protected paths can prompt in this mode, and so can an `rm` or `rmdir` that Claude Code recognizes as a critical-path removal.

**The command is `touch` with something extra.** Safe environment variable prefixes such as `LANG=C` or `NO_COLOR=1`, and process wrappers such as `timeout`, `nice`, or `nohup`, keep auto-approval for `mkdir`, `rm`, `rmdir`, `mv`, `cp`, and `sed`. They don't keep it for `touch`, which can prompt when given anything beyond plain file paths:

```bash
touch notes.txt             # plain path: auto-approved
timeout 5 touch notes.txt   # prefix: can prompt
touch *.txt                 # glob: can prompt
```

An option passed to `touch`, or a `LANG=C` prefix, has the same effect.

**The command isn't on either list.** A Bash command can prompt whenever it falls outside both the auto-approved filesystem commands (`mkdir`, `touch`, `rm`, `rmdir`, `mv`, `cp`, `sed`) and Claude Code's built-in read-only set. This is expected behavior for the mode.